**Q: I'm new to font licensing and ran into the SIL Open Font License in the anthropics/skills repository. What is it actually trying to achieve?**

The preamble of the SIL Open Font License (OFL) 1.1, reproduced in that repository's THIRD_PARTY_NOTICES.md, states three goals. The first is to stimulate worldwide development of collaborative font projects. The second is to support the font creation efforts of academic and linguistic communities. The third is "to provide a free and open framework in which fonts may be shared and improved in partnership with others." The preamble goes on to say that licensed fonts may be used, studied, modified and redistributed freely as long as they are not sold by themselves.